`GIT_SSH_COMMAND` and `GIT_ASKPASS` name programs that a Claude Code self-hosted runner's own git runs when it clones or fetches. Keep any program you name in either variable where sessions can't write to it, and do the same for any key or file on that program's command line. The runner's hooks directory and wrapper script call for the same protection. Self-hosted environments are in public beta on Team and Enterprise plans.